A QA tester has sent command-line requests to the backend of a Zoom chat demo, and one of them came back with an error status. She wonders whether any error means that the setup is broken.

The Team Chat runbook of the partner-built Zoom plugin, in the anthropics/knowledge-work-plugins repository, lists what to expect from its three curl probes, all under `/team-chat/`:

- `api/config` shows the required flags as configured.
- `api/bot/token` should return JSON, either a 200 or an actionable 4xx, and never an HTML 404 page.
- `api/channel/list` returns validation errors or data, not a generic 404.

An error status is therefore not always a failed probe. A JSON 4xx that she can act on from the token route, or a validation error from the channel list, matches the expected results. An HTML 404 page or a generic 404 does not.